An online bookstore's platform lead expects agents to create a new branch for each task. She doesn't want to edit a list of branch names every time, and she wants `main` left alone.

Self-hosted Claude Managed Agents handles this through `git.allowed_push_refs`, the setting that lists where agents can push. An entry that ends in `/` covers every branch under it:

```yaml
git:
  allowed_hostnames:
    - github.com
  allowed_push_refs:
    - refs/heads/agent/
```

With this in the server's settings file, an agent can push to `agent/fix-tests` but not to `main`.

If she decides that agents should only review the checkout code and answer questions about it, she leaves out `allowed_push_refs`. Agents then have read-only access to the allowed host.